`web_tools.enabled` is the setting that switches on the `web_search` and `web_fetch` tools for a self-hosted Claude Managed Agents server. Before setting it, verify that your inference provider supports the web tools your agents need. Then put the following in the server's YAML settings file:

```yaml
web_tools:
  enabled: true
```

The last step is to apply the change to the server.